Last on the `/claude-api build-eval` list of input sources is synthesis from the codebase: reading the Claude app's system prompt, tool descriptions, docs and tests, then generating candidate inputs that exercise the flow. The workflow labels this the lowest-fidelity option and tells the developer so. Inputs generated with nothing real to anchor them come out simplistic, and steering them afterwards costs the developer more than writing the cases would have.